**Who decides which pull requests Claude gets to approve in Claude Ship?**

Your team does. Claude Approvals, a beta agent in Anthropic's Claude Ship, follows an approval policy that the team writes as a file in its repo. That policy file spells out which changes need a person, how many people, and whether Claude's approval counts. Where the policy allows it, Claude can approve routine changes. Riskier changes can be left waiting for the people the team has named, so sign-off on them stays with those reviewers.